Marcus, a backend engineer at a bike courier company, has written a Python function that looks up the weather. He wants the company's assistant, built on Claude through Amazon Bedrock, to use it when riders ask about rain, but he isn't sure what remains to be done.

He has finished the first of five steps for adding a tool to Claude:

1. Write the tool function, a plain function that runs when Claude needs additional information.
2. Create a JSON schema specification that describes the function and its arguments.
3. Call Claude with that schema.
4. Run the tool when Claude requests it.
5. Provide the results back to Claude.

Marcus's next task is the schema, which helps Claude understand when and how to use the function. After the last step, Claude uses the weather result to formulate its answer to the rider.